**I've connected my workspace to the Slack plugin for Claude Cowork. What are some good first prompts?**

The Slack plugin's listing in the claude.com marketplace suggests several to try. To catch up on one channel, use "Summarize the latest activity in #product". To locate conversations on a topic, try "Find discussions about Q3 planning". Two of the suggestions produce drafts: "Draft an announcement about the new release" and "Generate my standup update from yesterday's activity". The last one spans two channels over a set period: "Create a digest of #eng and #sales this week". Between them, these five examples cover summarizing, finding discussions, announcements, standups and digests, and each is phrased as an ordinary sentence.